Draft the X, escalate, get more facts, watch and wait, something else: these five default branches make up the next-steps decision tree described under `## Outputs` in CLAUDE.md. They are meant to be adapted to the work just completed rather than treated as fixed. "The tree is the output; the lawyer picks." Closing with this customized tree is an instruction to Claude in `ai-tool-handoff`, the skill for Luminance and Kira handoffs in the corporate-legal plugin of Anthropic's claude-for-legal repository.